**Highlighting is off by one**

*Three text blocks in my search result. The Claude API citation says start 1, end 2. My UI highlights the first and second passages. Correct?*

No, only the middle passage should be highlighted. In a `search_result_location` citation, which is how Claude refers to a `search_result` block that you supplied, counting begins at 0 and the end index is exclusive. Index 1 is therefore the second block, and an end of 2 stops before the third.

With blocks on authentication, rate limits and error handling, in that order, the citation looks like this:

```json
{
  "type": "search_result_location",
  "cited_text": "Rate Limits: The API allows 1000 requests per hour per key.",
  "source": "https://docs.company.com/api-guide",
  "title": "API Documentation",
  "search_result_index": 0,
  "start_block_index": 1,
  "end_block_index": 2
}
```

Here `cited_text` holds the second block alone. `end_block_index` is always greater than `start_block_index`.